Dog owners talk to a puppy-training coach app daily for most of a year. Every call resends a long training handbook, and the developer guesses at request size by counting characters, then deletes the oldest messages when the guess gets big.

The app runs on Claude Models on Google Cloud (Anthropic managed), which has features for both problems at two levels of maturity.

With no beta label, prompt caching fits the repeated handbook. The default duration is 5 minutes, a 1-hour duration is also offered, and the developer can use automatic caching or explicit cache breakpoints, plus cache diagnostics. Token counting, also without a beta label, replaces the character guess.

The features for the ever-growing history are in beta: context editing, on-demand compaction and threshold compaction. Message threads and Resumable Messages are in beta as well. Check each feature page's **Availability** section for supported models.